**`effort` as the token control on Claude Fable 5.2**

`effort` sets how deeply Claude Fable 5.2 thinks, and lowering it is how migrated code keeps token spend down. It takes over the job of this setting:

```text
thinking: {type: "disabled"}
```

Claude Opus 4.8 accepts that configuration, and Claude Opus 5 accepts it at `high` effort or lower. Claude Fable 5.2 returns a 400 error for it, so remove it. Then revisit `max_tokens`, which covers thinking plus response text, and select content blocks by `type` instead of by position.